The write job in `review.yml`, the GitHub Actions workflow of the pull request review crew (anthropics/claude-quickstarts), runs after the crew job. It has the write token but no model key, and it runs none of the pull request's code. The job records the mark (the crew's check run) for the head and updates the crew's one comment. With `offer_fixes` on, it offers fixes as suggested changes or as one stacked pull request. In enforce mode it also asks for reviewers and sets the check `review-crew / people`.